**Q: If the TRES analyzer's Python script crashes on my file, the analysis just stops there, doesn't it?**

It isn't meant to. The tres-report-analyzer skill in the TRES Finance plugin for Claude Code normally extracts data from the XLSX export with the script `scripts/analyze_report.py`, run like this:

```bash
python /path/to/skill/scripts/analyze_report.py "/path/to/uploaded/file.xlsx" --output /path/to/output.json
```

The script writes a JSON file of extracted metrics. If the script fails, or if it does not yet support the report type, the skill tells Claude to fall back to reading the file directly with openpyxl and performing the analysis inline.